**Agent lifecycle in Claude Managed Agents (PHP)**

Claude Managed Agents separates two objects that developers often blur together. An *agent* is a persistent object that carries the configuration: `model`, `system` and `tools` are all set on it. A *session* is started from an agent and refers to it. A session cannot be created until its agent exists, which makes `$client->beta->agents->create()` the required first step in the Anthropic PHP SDK, ahead of any call to `$client->beta->sessions->create`.

Persistence shapes how the two calls are distributed over an application's life. The agent is created once. The ID that comes back is stored, and each later session receives that same ID:

```php
// Once, during setup
$agent = $client->beta->agents->create(
    name: 'Coding Assistant',
    model: 'claude-opus-5-6',
    system: 'You are a helpful coding assistant.',
);
$storedAgentId = $agent->id; // save this value

// Every time work arrives
$session = $client->beta->sessions->create(
    agent: $storedAgentId,
    environmentID: $environment->id,
);
```

Here `$client` is an `Anthropic\Client` and `$environment` is an environment created earlier. In production the first block belongs in setup code and stays out of the request path, which is the code that runs for each incoming request. Creating agents from PHP at all is intended for cases where they must be provisioned programmatically.

Sometimes one session needs a different model, system prompt or tool list. A new agent isn't required for that. The session's `agent` parameter has an `agent_with_overrides` form that replaces those values, and the replacement applies to that one session only.